**`/privacy-settings` in Claude Code**

The `/privacy-settings` command in Claude Code gives you access to your privacy settings. With it you can view and update those settings, or get a link to them on claude.ai. Availability is limited by plan: only subscribers to the Pro, Max, and Ultra plans can use the command. Type it at the start of a message in a session.